**Third-party connectors in Claude: who controls what**

A third-party connector in Claude is any connector built by someone other than Anthropic. Whether it is labeled Verified, Community or Custom, Anthropic doesn't run its servers and doesn't control how it handles the user's data. The connector's developer decides which tools it exposes and can change them at any time. A checkmark from Verified review doesn't move these responsibilities to Anthropic.